A developer at a camping gear store has crammed every instruction into one enormous prompt: gift advice, returns handling, trip planning, and cart rules. She wants a principled way to decide what goes where.

The shopping agent in the Claude for commerce blueprint shows a split based on how often an instruction is needed. Five skills load on demand:

1. Search and discovery
2. Purchase research
3. Planning toward a goal
4. Customer care
5. Memory and personalization

Rules that the agent needs on most turns live in the system prompt instead. These include grounding (stating products, prices, availability, and store terms only from tool results), cart and checkout semantics, and presentation.

Following that pattern, she would move trip planning and returns handling into on-demand skills and keep the cart rules in the system prompt. The open-source reference implementation is at https://github.com/anthropics/commerce-agents.